What an application wants to show while Claude thinks determines the thinking setting that it picks for a Claude API stream. For a summary of the reasoning, the value is `"summarized"`. For titles, `"titles"` puts one thinking title in every event that has text. For progress updates, `"updates"` fills progress update blocks with text and gives reasoning blocks an empty string. For nothing visible, `"omitted"` sends an empty string in one or more events. All four are values of `display`, and they shape the `thinking_delta` events.